# Design note: a SIEM collector for Claude for Government audit events

**Goal.** Forward administrative activity from Claude for Government, including sign-ins, role changes, key creations and seat assignments, to the agency's SIEM (security information and event management platform), such as Splunk or Microsoft Sentinel.

**Approach.** The Compliance API is a read-only HTTP endpoint from which security tools pull a continuous feed of audit events. The collector is therefore a scheduled job that polls it and passes each event along.

**Ordering.** The `order` parameter is `desc` (newest first) unless set to `asc` (oldest first). This collector uses `asc` so that events are forwarded in the sequence in which they happened, and it sends that value on every page. `after_id` continues in the chosen order and `before_id` goes back the other way, so the value has to stay constant.

**Page size.** `limit` caps the events on a page at any number from 1 to 5000. The default is 100; the collector asks for 500.

**Paging.** Each response has two opaque cursors. The collector passes `last_id` back as `after_id` to get the following page. It has no use for `before_id`, which takes `first_id` and pages the opposite way, and the two parameters cannot appear together.

```http
GET https://<claude-for-government-host>/gateway-api/v1/compliance/activities?since=<start-time>&order=asc&limit=500&after_id=<last_id>
x-api-key: <your-compliance-api-key>
```

**Request size.** The API answers `414` to a URL over 8 KiB or one with more than 256 query parameters. The unfiltered request above is far below both limits. If filtering by actor is added later and `actor_ids[]` is the sole repeated filter, the collector will send at most 135 values per request, so 300 actors would need three batches.